**Teaching Claude Code's auto mode about an environment**

To teach auto mode about the environment it works in, Claude Code can walk the user through a guided setup. Two inputs feed that setup: the project itself and the user's recent sessions, both of which it reads. Telemetry-disabled sessions can run it, and so can sessions on the Claude apps gateway, Foundry, Vertex and Bedrock. The feature arrived in version 2.1.304 as a slash command:

```
/auto-mode-setup
```